**Scheduling /controls-package on new walkthroughs**

A Claude Cowork scheduled task can run a custom `/controls-package` skill, which drafts a narrative, risk and control matrix (RCM) and flowchart, on each new walkthrough. Give Claude access to the parent Controls folder, then ask:

```
Set up a scheduled task for weekdays at 9am: check Controls for any new walkthrough file, run /controls-package against it, and write the narrative, RCM, and flowchart to a subfolder named for the process. Skip any walkthrough older than its package, and never overwrite an existing file.
```

For a folder on your computer, keep the computer on and awake with the Claude desktop app open.